**Which thinking modes can I choose from on Claude Fable 5.1? I want to compare extended against adaptive.**

That comparison isn't possible on this model, since Claude Fable 5.1 offers only adaptive thinking, and it is always on. With adaptive thinking, the model itself decides how much to think, and you influence the depth through the `effort` parameter.

Extended thinking is the manual mode in which a developer sets `budget_tokens`. It belongs to earlier models. For a useful experiment on Claude Fable 5.1, vary `effort` instead: run your prompts at the Claude API default of `high`, then at another level, and compare the results.